Environments Work endpoints open a third route to self-hosting Claude Managed Agents (beta), next to the `ant` CLI worker and the SDK workers for Python, TypeScript and Go. You call the endpoints directly and implement the worker yourself, which gives you more control. One platform calls for this route: with Claude Models on Google Cloud (Anthropic managed), implement your own worker instead of using the CLI or SDK worker.